The move from `coordinator` to `multiagent_20261001` in Claude Managed Agents (beta) is a single agent update that carries the whole `multiagent` block. Set `type` to the new value, list the callable agents in `subagents.predefined_agents` with their entries in the form they already have, and enable `advisor` with its model if the agent has one. The new type isn't available on Amazon Bedrock.

```json
{
  "multiagent": {
    "type": "multiagent_20261001",
    "subagents": {
      "type": "enabled",
      "predefined_agents": [
        { "type": "agent", "id": "agent_01J8XkN5uT3vHpLqRfWdY2" }
      ]
    },
    "advisor": { "type": "enabled", "model": "claude-opus-5-6" }
  }
}
```